**docx-js in the docx skill**

docx-js is what the docx skill in Anthropic's claude-agent-sdk-demos repository tells Claude to use when creating a Word document from scratch. It lets Word documents be built with JavaScript or TypeScript. After reading the skill's `docx-js.md` reference in full, Claude writes a JavaScript or TypeScript file using the Document, Paragraph and TextRun components, then exports the result as a .docx file with `Packer.toBuffer()`.